**Q: What does the Claude API return when an endpoint needs a beta that my organization doesn't have turned on, and how would I know which beta it is?**

It returns the error code `organization_not_enrolled_in_beta` with HTTP status 400. The Claude API beta reference defines this as the case where the beta that the endpoint requires is not enabled for the organization. To learn which beta is missing, read the error message, which names the beta value.

The details object is `BetaOrganizationNotEnrolledInBetaErrorDetails`. It does not carry the beta value as a field, and its only content is the code:

```json
{ "error_code": "organization_not_enrolled_in_beta" }
```